Claude 3.5 Sonnet and Claude 3.7 Sonnet served different purposes at Block at the time of Anthropic's case study. Block, which ran Claude through Databricks to power its AI agent codename goose, chose Claude 3.5 Sonnet for complex data analysis requiring sophisticated reasoning and Claude 3.7 Sonnet for requests that required more steps and planning. The company particularly valued Claude's tool use and code generation capabilities.